Who shrinks a desktop capture that is too big for the model? In a Claude API computer use integration, the application's own code does, because the API never downscales these images and answers an oversized one with a validation error. The rule covers every picture sent back in a `tool_result` block, whether it shows the whole display or a zoomed region. There is also no parameter for declaring the screen size. This is how the computer use toolset, declared in `tools` as `{"type": "computer_toolset_20260801"}`, handles images.